**Q: How do I parse something like `recording:read:master` in Zoom OAuth?**

That is a Classic scope. The scopes architecture guide in the partner-built Zoom plugin (part of Anthropic's knowledge-work-plugins repository) gives the Classic format as:

```
{resource}:{action}:{level}
```

In `recording:read:master`, the resource is recordings, the action is read and the level is `master`, so the scope reads recordings across all sub-accounts. The guide gives two more examples. `meeting:write:admin` creates or updates meetings for all users on the account. `meeting:read` has no level segment at all, and it reads only the user's own meetings.